A recruiting firm blocked a job-board host for Claude in Slack. Later, a recruiter pastes a link to that board and Claude opens the page anyway.

The firm used a block entry, a rule in a Claude Tag Bundle that refuses matching requests (the Claude Tag API is in beta for Claude Enterprise organizations). Such entries act only on requests passing through Agent Proxy. In an environment hosted by Anthropic, pages opened with Claude's fetch tool and plain HTTP requests answer to the environment's network access setting, so the block entry had no effect on the pasted link.

Shutting the host out takes two controls together. The block entry stays in place for requests that Agent Proxy handles. The channel must also use an environment that doesn't allow the job-board host, which stops the fetch tool and plain HTTP requests from reaching it.